**Error `tool_result` blocks: three bash failures and their messages**

An error `tool_result` is the block with `"is_error": true` that an application returns when a command requested through the Claude API bash tool (`bash_20250124`) fails. Three kinds of failure show how its `content` reads:

| Failure | Example `content` |
| --- | --- |
| Execution timeout | `Error: command did not finish within 30 seconds` |
| Command does not exist | `bash: nonexistentcommand: command not found` |
| Permission issue | `bash: /root/sensitive-file: Permission denied` |

Only the message and the `tool_use_id` vary with the call; the block structure is the same for each.